**Keeping the Auto mode safety check on a single model**

In Claude Desktop on 3P, the safety check built into Claude Code can switch to the session's own model, for example after its first request in a session fails. An organization that wants it to stay on one model picks one that its provider serves, Claude Sonnet 5 for instance. Picking a weaker model carries a risk, since actions that the default would block may get through. The provider's own Auto mode reviews stay as they are, whichever model is picked. For tasks and Code sessions, the setting that holds this choice is `autoModeClassifierModel`.